The sample command validator for the Claude API bash tool is stricter than Anthropic's other bash tool examples. Those examples use spaced `&&` chaining, pipes and redirection, and this Python check refuses all three when the operator is a separate word:

```python
SHELL_OPERATORS = {"&&", "||", "|", ";", "&", ">", "<", ">>"}
```

Deployed without edits, the validator would therefore turn away commands of that style when Claude requests them. The sample's lists are not a platform rule. Each application decides which commands and which operators it permits.